**I want my "out of budget" alert to include the amount spent. When do I have both pieces?**

*Reading the event stream of a Claude Managed Agents session. Which event closes out a budget pause, and has the cost arrived by then?*

Fire the alert on `session.status_idle` with `stop_reason: budget_reached`, which is the last event of the pause. The cost is already in hand at that point, because `session.usage` always comes immediately before that idle event. `session.usage` is a snapshot of the session's cumulative usage and tracked list cost. Both events follow the per-thread `session.thread_status_idle` events, so the full order is thread idles, then `session.usage`, then `session.status_idle`. Save the usage snapshot when it arrives and read it in your idle handler. Listen on the session stream, since child threads' own streams do not carry `session.usage`.